Priya, a platform engineer, is writing her company's first `gateway.yaml` for the Claude apps gateway. Her database team handed her a connection string listing three hosts separated by commas, and she wonders whether she can paste it in or leave the database out entirely.

She can do neither. The `store` block is one of the five required sections of `gateway.yaml`. It points the gateway at a PostgreSQL database, where the gateway keeps device grants and rate-limit counters. Inside the block, only `postgres_url` is required. It must be a `postgres://` or `postgresql://` URL naming a single host, and a comma-separated list isn't accepted. Priya asks the database team for one hostname and references the resulting URL through an environment variable, since secrets such as `postgres_url` shouldn't be written directly in the file:

```yaml
store:
  postgres_url: ${GATEWAY_POSTGRES_URL}
```

Boot fails if that variable is undefined.